**`NewToolRunner()` and what your code supplies**

`client.Beta.Sessions.Events.NewToolRunner()` is the Go session tool runner for Claude Managed Agents (beta), which runs tool calls for one self-hosted session. Python calls it `client.beta.sessions.events.tool_runner()` and TypeScript calls it `client.beta.sessions.events.toolRunner()`. Preparation is left to you: set up `AgentToolContext` (the execution context for tool calls), build the tool list, and pass it as `Tools` (`tools` in Python and TypeScript). The runner also takes `MaxConcurrentCalls` (Python: `max_concurrent_calls`; TypeScript: `maxConcurrentCalls`), the same concurrency option that `EnvironmentWorker` offers.